The `/product-legal:customize` skill in Anthropic's claude-for-legal repository tells Claude to flag guardrail degradation during profile edits. It calls three things "load-bearing" and says not to remove them: the `[review]` flag, source attribution tags and the `[verify]` tags on cited regulations. The skill adds that the substantiation requirement on claims is the thing `/marketing-claims-review` exists for, so weakening that requirement defeats the skill.